**Q: Hospital observation stays: how does Anthropic's procedure-coding skill code them?**

Observation hours are part of the HCPCS Level II checklist in the procedure-coding skill from anthropics/healthcare. HCPCS Level II codes are one letter plus four digits and cover items CPT does not. When the note shows the patient was placed in or remained in observation status, the skill tells Claude to code the per-hour observation service. A second code depends on how the patient arrived: the direct-referral code is added when the patient was placed in observation without a preceding emergency department (ED) visit.